**Q: Max file size between Claude Desktop on 3P and a managed MCP server?**

For version 19.56994.0 or later, with servers an administrator deploys through `managedMcpServers`:

- **Sending:** up to 499 MB per file. The Gmail, Google Drive, and Microsoft 365 servers have lower limits: 10 MB per file and 23 MB per email for Gmail, about 7 MB per file for Drive, and 10 MB per file for OneDrive and SharePoint.
- **Saving:** up to 500 MB per file.

Code sessions get more room for saving in Claude Desktop 20.12914.0 or later. There, Claude can save up to 1,000 files from one call, each up to 5 GB and up to 50 GB combined.